A historian's archive tool packs transcribed letters into each request using a home-made rule: up to roughly 700,000 words per call. The rule was written for Claude Opus 4.6, and the developer plans to reuse it on Claude Opus 5.6 because both models list a 1M-token context window.

The word limit won't carry over, because the tokenizer, which turns text into tokens, has changed. Models before Claude Opus 4.7, including Claude Opus 4.6, fit about 750k words in 1M tokens. On the current tokenizer, introduced with Claude Opus 4.7, 1M tokens is roughly 555k words, or 2.5M Unicode characters.

The same letters therefore use more tokens on the current tokenizer, and a 700,000-word bundle would exceed 1M tokens. The developer should lower the packing limit to below about 555k words and redo any per-token cost estimates.